Better code and worse browsing came out of the same style of prompt in Anthropic's internal testing of the beta advisor tool on the Claude API. On a browse-comprehension benchmark (n = 1,266), a close variant cost about 4 percentage points of accuracy. On a coding benchmark, a close variant lifted Haiku pass rates by about 7.5 percentage points. The baseline each time was the built-in default guidance for consulting the stronger advisor model. The prompt behind this tradeoff is the Haiku coding block, intended for Claude Haiku 4.5 executors on predominantly coding or write-task work.